# Code review: a directory guard for Claude Code

A teammate submitted this Python command hook for Claude Code's `PreToolUse` event, which fires before a tool call. Exiting with code 2 blocks the call. The intent is to stop Bash commands outside one project, except in the permission mode labeled Manual.

```python
import json, sys

data = json.load(sys.stdin)
if data.get("permission_mode") == "manual":
    sys.exit(0)
root = data.get("session_root_dir")
if data["tool_name"] == "Bash" and root and root != "/home/user/my-project":
    sys.exit(2)
```

**The mode check never matches.** Claude Code delivers Manual mode as `"default"` and never as `"manual"`. The possible values of `permission_mode` are `"default"`, `"plan"`, `"acceptEdits"`, `"auto"`, `"dontAsk"` and `"bypassPermissions"`. Keeping `.get()` is sensible, since some events don't carry the field.

**The guard lets calls through when the field is missing.** `session_root_dir` requires Claude Code v2.1.359 or later. On an earlier version `root` is `None` and the command proceeds. A hook that blocks on this field should block when it is absent too.

**The field choice is right for a stable location.** It holds the absolute path the session works from, such as its worktree, and a `cd` by Claude leaves it unchanged. A subagent's own worktree has to be read from `cwd`. The value is also no evidence that the user approved the directory, because Claude can move the session itself.

**Reading `tool_name` is fine.** It is specific to the event, as are `tool_use_id` and `tool_input`, which for Bash looks like `{"command": "npm test", "description": "Run test suite", "timeout": 120000, "run_in_background": false}`.

Revised version:

```python
import json, sys

data = json.load(sys.stdin)
if data.get("permission_mode") == "default":
    sys.exit(0)
if data["tool_name"] == "Bash" and data.get("session_root_dir") != "/home/user/my-project":
    print("Session root is missing or unexpected", file=sys.stderr)
    sys.exit(2)
```